`virtualAudioSpeaker` and `virtualAudioMic` are session context fields in the Zoom Video SDK for Linux that take a virtual speaker and a virtual microphone. They matter in Docker and other headless environments, which have no audio devices. The Zoom plugin's `video-sdk/linux` skill, in Anthropic's knowledge-work-plugins repository, says to set them before joining the session, as in this example:

```cpp
session_context.virtualAudioSpeaker = new VirtualSpeaker();
session_context.virtualAudioMic = new VirtualMic();
```